**`search_slack_messages` versus `query_slack` as tool names**

The name `search_slack_messages` is the better choice than `query_slack` for a tool that will be found through tool search in the Claude Agent SDK. Tool search loads tool definitions on demand rather than upfront, and it matches the agent's queries against tool names as well as descriptions. A descriptive name like `search_slack_messages` surfaces for a wider range of requests than `query_slack` does.